One case of the Claude Messages API error `each tool_use must have a single result` involves an async call's first running result, the `tool_result` with `status: "running"` that opened the call. Another result follows it with no response from Claude in between. When that newer result is final, send it alone in place of the two. When it is running too, remove it and hold its output until after Claude's next response.